A tool calling loop that keeps requesting responses from the Claude API needs an exit condition and a way to pick out the answer. The Claude Cookbook's traditional loop, in Python with the Anthropic SDK, returns the text of the earliest text block in the last response, with `None` as the default:

```python
next((block.text for block in response.content if isinstance(block, (BetaTextBlock, TextBlock))), None)
```

The loop reaches this line and stops calling the API when `response.stop_reason` has the value `"end_turn"`.